The tuning sequence for a finished dynamic workflow run in Claude Managed Agents (beta) applies to quality, cost and speed alike. The dynamic workflow is the plan the agent wrote for the run.

1. Read what needs no paid turn: the phases in `workflow_run.created`, each thread's first input, and the `system` of workflow-defined agents.
2. Read the workflow that run used, by asking the agent in a paid turn, with the user's approval.
3. Edit the agent or the client code.

Skipping step 2 makes the change an inference from events and threads. If the user dictates the exact edit, it can be made right away, noting that the workflow is unread.